A genealogy startup is adding an assistant that traces family lines through census and parish records, and its developer has to decide how hard Claude Fable 5.2 should work on each request. The control for this is the `effort` level, which sets how much the model thinks, how many tool calls it makes, how long a turn takes, and how many tokens it uses.

On the Claude API, Claude Fable 5.2 defaults to `high`, and that is the right place to begin, since `high` delivers most of the model's capability gain. Going above it, to `xhigh` or `max`, brings gains that are uneven and depend on the task. The developer should collect sample research questions with known answers, score them at `high`, and then move up or down only when those evals support the change.